Every morning Deniz launches the same saved multi-agent review in Claude Code's manual permission mode, and every morning he confirms it. He once looked for a way to silence the question on a freshly written script and found none.

These runs are dynamic workflows, scripts that orchestrate many subagents (on paid plans, API access and supported cloud platforms; on Pro, switched on in `/config`). The CLI approval prompt has an option labeled **Yes, and don't ask again for `<name>` in `<path>`**. Choosing it starts the run and skips the prompt for that workflow in that project from then on.

Claude Code offers the option only when a bundled, saved or plugin workflow is run by name. A script that Claude wrote for the current task doesn't get it, which explains what Deniz saw. His saved review, run as `/<name>`, qualifies.